The Claude Academy course "AI Fluency for educators" is divided into two parts, each with 2 lessons. The first, "Introduction and AI Fluency Framework", summarizes Delegation, Description, Discernment, and Diligence applied to student contexts. The second, "AI Fluency applications for educators", applies that 4D framework to course design and learning materials.